Before launch, a QA tester named Olu reviews an app that displays Claude's working-out in a side panel. Every test reply from Amazon Bedrock so far has had readable reasoning, and he wonders what the panel does when the reasoning arrives unreadable.

The app uses extended thinking, the feature in which Claude reasons before giving its final response, and code that handles it should be tested against two scenarios. The first is normal reasoning content, where `reasoningText` holds the thinking `text` and its `signature`. The second is redacted content: when safety systems flag Claude's thinking, a `redactedContent` field holding an encrypted byte string comes back instead of readable text.

Olu does not have to wait for a redaction to occur naturally. A special test string exists that forces Claude to return redacted content, which lets him confirm that the code handles both cases properly.